Sam develops a restaurant-booking assistant and has an environment variable that sends Claude traffic to a test host. It worked until she began naming a saved sign-in on her commands. Now the test host receives nothing.

In the latest version of the `ant` CLI, API requests made with `--profile` disregard `ANTHROPIC_BASE_URL`, provided no key or token is piped in. The destination is chosen in this order:

1. The `--base-url` flag, if passed.
2. The `base_url` stored in the profile.
3. `https://api.anthropic.com`, when the profile has none.

Sam's profile has no `base_url`, so her requests went to the third option. She can pass the host per command or save it, since `base_url` is a writable key for `ant profile set`:

```bash
ant --profile other-ws models list --base-url https://test-host.example.com
ant profile set base_url https://test-host.example.com --profile other-ws
```

The address is a placeholder for her host.